Before labeling the parts of a prompt, a developer at a school software company goes looking for the approved vocabulary. His app asks Claude for feedback on a student's essay and includes a sample essay written by the teacher, and he assumes only certain labels are allowed.

No official list of XML tag names exists for prompts on Claude Platform, so he picks his own. XML tags are labels in angle brackets that wrap a part of the prompt. The guideline is that each name should say what's inside the tag, so Claude knows what that part is. For his two essays he might write:

```text
<student_essay>
(the essay that needs feedback)
</student_essay>

<teacher_sample_essay>
(the sample written by the teacher)
</teacher_sample_essay>
```

Both names are his own choice, and each one states whose essay the tag holds.